**Q: I remember that computer use on the Claude API needs a beta header, a tool named "computer" and my screen's width and height. Is that still how a new project should declare it?**

That describes the earlier tool, `computer_20251124`. The current request shape is the computer toolset, which is generally available (GA) and needs no beta header. You declare it with a single entry in `tools`:

```json
{
  "tools": [{"type": "computer_toolset_20260801"}]
}
```

Leave out `name`, and leave out the display dimensions as well: the toolset entry has neither. That one entry gives Claude a set of member tools, such as `screenshot`, `left_click` and `type`, for working with the desktop your application provides. Check that your model and platform offer computer use, then use this shape for new work.